Before a Monday meeting, a marketing manager at a luggage brand wants many different ad ideas for one suitcase, laid out as image files her team can flip through. Running one job per idea would mean many separate commands.

In the QuickDesign CLI, `ad-creator advantage-plus` fans out 16 ad concepts in parallel from a single product URL. Its optional flags are `--brand-kit`, `--wait` and `-o`. Here `-o` takes a directory rather than a file: every completed concept is saved to `<dir>/<concept>.jpg`, so each file name tells her which concept produced it.

```bash
quickdesign ad-creator advantage-plus --product-url <product-url> --wait -o ./ads
```

QuickDesign's README says these Advantage+ batches commonly take 5–15 minutes.